Something sophisticated, developer-friendly and suited to integration into its own system was what Tidio wanted when it evaluated AI models, and its chief executive said ChatGPT was not a good solution for the company. Tidio settled on Claude, which powers its Lyro agent. "We loved the quality, design, and attention to building a solution for SaaS creators," said that executive, Tidio CEO Tytus Gołas, in Anthropic's customer story.